**Commercial account first, then the account hosting Bedrock**

One kind of Claude Desktop on 3P deployment requires the administrator to enable Claude models in two AWS accounts, in a set order. The work begins in a linked commercial AWS account, and only afterward moves to the account where Amazon Bedrock will serve the app. This sequence applies when the hosting account is an AWS GovCloud (US) account.